**`gen_ai.provider.name` in Claude Code traces**

`gen_ai.provider.name` appears on Claude Code's beta trace spans in v2.1.300 or later and identifies the provider in use. It takes one of three values:

- `aws.bedrock` for Amazon Bedrock or its Mantle endpoint
- `gcp.vertex_ai` for Google Cloud's Agent Platform
- `anthropic` in every other case

A similar-looking attribute, `gen_ai.system` on the `claude_code.llm_request` span, does not vary by provider and always reads `anthropic`.